**Q: First time debugging Claude's client-side fallback. Where do I even look to see what happened?**

Client-side fallback is the beta SDK middleware that retries a refused request on models you list, and three places show you what it did.

- **The response.** Its `model` field and its `fallback` blocks tell you which models ran.
- **The usage.** Read `usage.fallback_credit` to check whether the credit applied. Do this on a non-streaming response.
- **Your own middleware.** SDK middleware registered after the fallback middleware sees every request, so it can log each attempt.

Start with the response to learn which models were involved, and add the logging middleware when you need a record of each request.